When a vulnerability is confirmed to be under active exploitation, Anthropic's advice is to patch it immediately, and to handle it as an emergency if it can be reached from a network. That advice comes from Anthropic's post "Preparing your security program for AI-accelerated offense." The list of such vulnerabilities that Anthropic points security teams to is the CISA Known Exploited Vulnerabilities catalog, abbreviated KEV.